**Q: Am I right that the EULER for Partner Managers plugin bundles four skills? I'd like the exact names.**

Yes, the Claude marketplace listing for EULER for Partner Managers shows four included skills:

- `generate-qbr` writes a Quarterly Business Review (QBR) document for one partner.
- `partner-briefing` prepares a short briefing about one partner ahead of a meeting.
- `pending-approvals-triage` builds a worklist of the items waiting on a customer admin's approval.
- `portfolio-pulse` gives a one-screen view of a customer's entire partner portfolio.

The first two concentrate on a specific partner, while the last two look across pending approvals and the portfolio as a whole. The plugin is aimed at partner-relationship managers working in customer-admin scope.